The rollup template of `/portfolio-status`, a skill in Anthropic's litigation-legal plugin, treats the four risk bands differently. Critical and High matters are listed by slug, the short name that identifies a matter, while Medium and Low show only a count. The Medium row can be expanded with `--risk=medium`. Upcoming deadlines are grouped into three windows: 14 days, 15–30 days and 31–60 days. Overdue deadlines are flagged separately from those windows.